An agricultural co-op runs two crop-advice bots: one calls the Claude API directly, and the other goes through Microsoft Foundry. The lone developer's plan for both is to wait until a retirement message shows up in the inbox.

That plan fits only the first bot. Anthropic emails customers who have active deployments of the affected model on the Claude API. For a cloud platform, even one that Anthropic operates such as Microsoft Foundry, the guidance is to check which retirement dates apply instead of relying on an email.

For the Foundry bot, the developer reads the model deprecations page (platform.claude.com/docs/en/about-claude/model-deprecations), where retirements are announced in advance. Its dates cover Anthropic-operated platforms, and where one of them has a different date for a model, that date appears with the platform's name.